**When a model names a risk that the report never raised**

In an August 2026 Claude Academy demo for the fictional consultancy Meridian, Claude Haiku 4.5 filled the `top_risk` field in half of the 10 reports that lacked a risk section, where null was correct. In case r045, the report said "the team does not anticipate any issues with the renewal," and the permit renewal still came back as the top risk. The cause was in the prompt: its line closed with "or null" and gave no rule for using it. Newer models will give different results.